For a GCC High or DoD tenant, whose sign-in host is `login.microsoftonline.us`, switching from the OS broker to the system browser with a `.us` address is the setup for gateway, Amazon Bedrock, Workforce Identity, and managed MCP server sign-ins in Claude Desktop on 3P. One inference provider is different: its broker, browser, and device-code flows all use `login.microsoftonline.com`, so changing the flow leaves the host as it was. That provider is Microsoft Foundry.